Brand Voice, Tribe AI's plugin for Claude Cowork, has a top level made of two files and five directories. The `.claude-plugin/` directory holds the plugin manifest, `plugin.json`. The `.mcp.json` file defines 7 MCP server connections, and `README.md` is the documentation. The remaining directories are `agents/`, `commands/`, `settings/` and `skills/`.

```
├── .claude-plugin/
│   └── plugin.json
├── .mcp.json
├── README.md
├── agents/
├── commands/
├── settings/
└── skills/
```